**Machine name present from a login shell but missing in a Claude Desktop SSH session**

When the machine name reaches the telemetry backend after running `claude` in a login shell, yet is absent for a Claude Desktop SSH session, the export is likely in `/etc/profile` or another file limited to login shells, which Desktop doesn't use to launch Claude Code. The name also goes missing if it was configured on the computer running Desktop, as Desktop doesn't forward it. Both cases have the same fix: on the remote machine, place `OTEL_RESOURCE_ATTRIBUTES` in the `env` block of the managed settings file.